November 3, 2026 is the date on which Anthropic announced that Claude Enterprise organizations could obtain transcripts of sessions begun with Claude in Slack, with the feature labeled as a beta. Those sessions are Claude Tag sessions, and the interface that returns their transcripts is the Compliance API. The changelog entry carrying the news is titled "The Compliance API returns Claude Tag sessions."